An IT administrator at an architecture firm, Fatima, is building a small inventory screen. She wants a badge on each Skill record that shows whether her own colleagues wrote it or it came from somewhere else, and she had planned to guess from the names.

The Claude API's `BetaSkill` object (beta), which Create Skill at `POST /v1/skills` returns, already records this in its `source` field. The field is an object, for example `{"type": "custom"}`, and there are four possible values:

- `"custom"`: written by the platform user and private to their workspace
- `"anthropic"`: published by Anthropic, shared and read-only
- `"anthropic_example"`: a sample Skill published by Anthropic
- `"plugin"`: resolved from an installed plugin

Fatima reads the `type` inside `source` and maps each of the four values to a badge, marking the `"anthropic"` ones as read-only.